**Q: Claude Code login: no browser popped up. Then when I finally signed in, the page showed me a code instead of sending me back. What now?**

Both situations have a manual path. When the browser doesn't open automatically during Claude Code login, press `c` in the terminal. That copies the login URL to your clipboard, and you paste it into your browser yourself. After you sign in, the browser may show a login code rather than redirecting back. Copy that code and paste it into the terminal at the prompt that reads `Paste code here if prompted`. The terminal shows `Login successful` when the login has completed.